A setup token for a Claude Enterprise MCP tunnel lets whoever holds it add or revoke a certificate authority (CA) on that tunnel, up to the moment the token is revoked. Revocation does not undo an addition: a CA the holder added remains active afterward. For that reason, the leak response follows the revoke with a check of the tunnel's certificates and tokens.